On Helm, the setup component of an MCP tunnel (research preview on Claude Platform) is a pre-install hook Job. A failed Job is left behind so that you can inspect it, and Helm doesn't manage hook resources, so it must be deleted before a retry. These commands read the logs, uninstall the release and delete the Job:

```bash
kubectl logs job/mcp-tunnel-setup -n mcp-tunnel
helm uninstall mcp-tunnel -n mcp-tunnel
kubectl -n mcp-tunnel delete job mcp-tunnel-setup
```